A helpdesk automation fails to authenticate, and the ticketing vendor's logs show an odd opaque string where the API key should be.

That string is the placeholder used by Claude Managed Agents vaults (beta). An `environment_variable` credential stores a placeholder in the sandbox and substitutes the real secret when a request goes out. In a location where substitution is disabled, the placeholder is neither replaced nor removed, so it travels to the third party literally.

Two causes explain a literal placeholder on arrival:

1. The part of the request holding it is disabled in the credential's `injection_location`, whose booleans are `header` and `body`.
2. The destination host is not covered by `allowed_hosts` in the credential's `networking`.

The developer compares the key's position in the request with `injection_location`, then checks the vendor's hostname against `allowed_hosts`.